**Comparison: what the `/pre-meeting` prep doc contains and what it leaves to others**

The `/pre-meeting` skill in Anthropic's Claude for Financial Advisors plugin produces a client review prep doc whose eight numbered parts run from Client Snapshot, Relationship Signals and Since We Last Met, through Portfolio Review and Planning Opportunities, to Proposed Agenda, Talking Points & Anticipated Questions and finally Action Items (draft — confirm in meeting). Several of them carry limits on what Claude writes.

| Topic | In the doc | Kept out of the doc |
| :-- | :-- | :-- |
| Portfolio analysis | A meeting summary ending in one line that offers `/portfolio-rebalance-review` | Inline depth: the full drift analysis, rebalancing options, tax-aware trades and rationale memo come from that other skill |
| Financial plan | MoneyGuide's net worth, probability of success and goals, quoted exactly as color under Planning Opportunities | Any computed or invented plan probability, funded status or Monte Carlo result; a standalone plan section |
| Platform flags and fund ideas | A discussion item marked † | A move on the holding: review, swap, trim, sell |
| Outside content | Material from a connected, vetted provider such as BlackRock or Capital Group, cited to what it returned in the run | Articles, notes, studies or links from memory or from a search Claude ran on its own |

Wherever a † item appears in the agenda, talking points or action items, one line accompanies it: "† flagged by [platform] for discussion; not a recommendation".

The research limit exists because unverified content that sways a client's decision is a liability. Without a vetted provider, market topics stay plain-English points with no outside reference. An advisor may still request articles; Claude then runs the search and states in chat that the results are unvetted web content.